A genealogy app searches scanned parish archives, and each search runs for several minutes. Its Python assistant handles this with async tools on the Claude Messages API: it answers the search call right away with a `tool_result` whose `status` is `"running"`, sends the findings in a later `tool_result`, and declares the wait tool. All of this goes through `client.messages.create` with no beta header.

The developer now wants server-side `fallbacks` as well. That is a beta feature, so two things change. The request goes through `client.beta.messages.create`, and it carries the beta header of `fallbacks`.

Both requirements come from `fallbacks`. Async tools have no beta header and don't need the beta call, so the developer adds only the header that `fallbacks` asks for. If the app later drops `fallbacks` and uses no other beta feature, it can return to `client.messages.create` and keep async tools.